Correct IAM permissions don't always unlock rate limit increase requests on Claude Platform on AWS. An admin whose principal has both required IAM actions can still see **Contact sales**, or hit an error on sending, if the organization has HIPAA readiness enabled, a Zero Data Retention (ZDR) arrangement, or customer-managed encryption keys (CMEK) turned on. The alternative, open to every organization, is the Anthropic account representative or Anthropic support (support.claude.com). Send them the details that the Claude Console's **Request higher limits** form would have collected.